**How do I force a query argument onto a call that ignores extra parameters?**

*New to this library. I need an undocumented query value on a message batch lookup, and maybe a custom header too.*

Use request options, the object passed as the last argument of a method in the Anthropic TypeScript SDK (`@anthropic-ai/sdk`). The SDK silently drops extra parameters on `DELETE` requests and on calls without query or body parameters of their own. For those, the `query` or `body` request option carries the value:

```typescript
const client = new Anthropic();

// id is the ID of your message batch
await client.messages.batches.retrieve(id, {}, { query: { baz: "value" } });
```

Headers go in the `headers` request option. Keep in mind that `query` replaces the method's own query parameters and `body` replaces the entire body.